Costs for a real estate listing assistant were low at launch, when its developer confirmed that the Claude API was reusing the big instruction block. Months later they have crept up. He rereads the original setup code and finds it correct.

He is probably looking in the wrong place. Prompt caching, which reuses a byte-identical prompt prefix, typically breaks as a regression and not as a bad first implementation. It works when written, then a later change to prompt assembly makes every request miss, and the miss goes unnoticed for months. Three typical changes are:

- a new dynamic field in the system prompt
- a feature that rewrites conversation history
- a tool list that stopped being deterministic

He should review later edits to the code that builds `tools`, `system` and `messages`, and check `cache_read_input_tokens` in the response's `usage` object to see whether tokens are still served from cache.